**What operations does the Zoom Phone API offer for managing provision templates themselves?**

There are five, grouped under the Provision Templates tag in the Zoom Phone API reference that ships with the Zoom plugin in Anthropic's knowledge-work-plugins repository. `GET /phone/provision_templates` lists the templates (`listAccountProvisionTemplate`), and a POST to that same path adds one (`addProvisionTemplate`).

The other three act on one template, identified at `/phone/provision_templates/{templateId}`. GET retrieves it (`GetProvisionTemplate`), PATCH updates it (`updateProvisionTemplate`) and DELETE removes it (`deleteProvisionTemplate`). The operation IDs are not capitalized uniformly: `GetProvisionTemplate` begins with a capital letter, and the other four begin in lowercase. Paths are relative to `https://api.zoom.us/v2`.